A backend engineer at an insurance-software vendor wants to try Claude Fable 5.1 for summarizing claims. His company's Claude API organization uses zero data retention (ZDR), and he assumed any model would work under that arrangement.

Claude Fable 5.1 is one of the Covered Models, and Covered Models require 30-day data retention. They aren't available under ZDR unless Anthropic has expressly authorized that for the organization, for example under Enterprise Frontier Safeguards. His first step is to find out whether his company has such an authorization. If it doesn't, data retention has to be turned on before Covered Models can be used. An Admin, Owner, or Primary Owner does that for a non-default Workspace on the Claude Console's **Data retention** page by selecting "Standard data retention (30-day retention)", saving, and accepting the terms.